**Compliance API: base URL, path, auth header?**

*Have a key already. Where do requests go and which headers do I set?*

For an organization with a Compliance Access Key or an Admin API key, send requests to `https://api.anthropic.com` and put the key in the `x-api-key` header. All Claude Compliance API endpoints sit under `/v1/compliance/*`, and each request takes the `anthropic-version` header, for example `2026-10-21`. A cURL call to the Activity Feed shows all of these together:

```bash
curl --fail-with-body -sS \
  "https://api.anthropic.com/v1/compliance/activities?limit=1" \
  -H "x-api-key: $ANTHROPIC_COMPLIANCE_ACCESS_KEY" \
  -H "anthropic-version: 2026-10-21"
```

Organizations on Claude Platform on AWS or Claude Models on Google Cloud (Anthropic managed) authenticate differently, using their platform's credentials and base URL.